**Q: The latest version of a plugin we uploaded to our Claude organization is broken. Can I put everyone back on the old one?**

Yes, for a plugin or skill your Team or Enterprise organization uploaded, any earlier version can become the one members get:

1. In **Organization settings**, go to the **Inventory** tab of **Plugins & skills** or the **Plugins** page.
2. Open the menu at the end of the item's row and select **Version history**.
3. Open the menu of the version you want, select **Revert to this version**, and confirm.

Members then get that version, and the **Current** marker moves to it. Reverting isn't available for an item synced from a repository, which you fix in the repository and sync again.